**Q: `MessageBatch.ProcessingStatus.ENDED` looks like an enum constant, so I've been checking my Claude batch with `==` in Java. Any problem with that?**

Yes. In the Anthropic Java SDK, `MessageBatch.processingStatus()` returns a class, not a Java enum, despite the uppercase constant name. On objects of an ordinary class, `==` tests whether two references are the same instance, so it is the wrong comparison here. Use `equals` when checking a Message Batches API batch:

```java
if (batch.processingStatus().equals(MessageBatch.ProcessingStatus.ENDED)) {
    System.out.println("Succeeded: " + batch.requestCounts().succeeded());
}
```

The same applies to a polling loop. Write its condition as `!batch.processingStatus().equals(MessageBatch.ProcessingStatus.ENDED)` and not with `!=`.